**Q: I want an invoice look in pdf-lib, with a colored title, a gray bar and a little table. How does the research agent demo lay that out?**

In anthropics/claude-agent-sdk-demos, the research agent's pdf skill reference draws styled text with `page.drawText` and shapes with `page.drawRectangle`. Positions near the top are written as `height` minus an offset. Here `width` and `height` come from `page.getSize()`, the fonts from `embedFont`, and `items` is an array of rows:

```javascript
page.drawText('Invoice #12345', {
    x: 50, y: height - 50, size: 18,
    font: helveticaBold, color: rgb(0.2, 0.2, 0.8)
});
page.drawRectangle({
    x: 40, y: height - 100, width: width - 80,
    height: 30, color: rgb(0.9, 0.9, 0.9)
});
let yPos = height - 150;
items.forEach(row => {
    let xPos = 50;
    row.forEach(cell => {
        page.drawText(cell, { x: xPos, y: yPos, size: 12, font: helveticaFont });
        xPos += 120;
    });
    yPos -= 25;
});
```

The table-like content comes from two loops: x increases for each cell and y decreases for each row.